Every code review, open-source maintainer Nikhil opens Claude beside his editor and types the same three words to get started. He wants one key to open the chat with that request already filled in.

The Claude Code VS Code extension has three commands for placing Claude that have no keyboard shortcut listed: **Open in New Window** opens a new conversation in a separate window, **Open in Side Bar** opens Claude in the sidebar, and **Open in Terminal** opens Claude in terminal mode.

The sidebar command supports what Nikhil wants. On Claude Code v2.1.330 or later, he binds a key of his choice to `claude-vscode.sidebar.open` and gives the binding these arguments:

```json
"args": { "prompt": "Review this file" }
```

Pressing that key prefills a new sidebar conversation with "Review this file".